**Do Claude Enterprise project tag reports just look at whatever label a project has today?**

No, they go by timing. In the project tags beta, each piece of usage in a claude.ai project counts toward the value that the project had when that usage occurred. Say a project's `team` tag key holds `research` through March, and your system changes the value to `legal` on April 1. March usage is counted under `research`, and usage after the change is counted under `legal`. The same rule matters for a project that you haven't labeled yet, because a project tag counts in reports only from the time you set it. Update values promptly when a project changes hands.